Entendre's page in Anthropic's Claude marketplace has a Tools heading with three entries: `list_directory`, `read_file` and `execute_code`. The page gives the names without describing them. Entendre itself is presented there as a way to connect Claude to Entendre's Unified API and work across accounting data from one conversation.